`DECLARED-USE-CASE.md` is a file supplied with Binder Gauntlet, Anthropic's skill for de novo miniprotein binder design. It holds a use-case statement for users to paste and adapt. The statement covers computational design and in-silico screening of such binders against named targets, carried out by protein-engineering and computational-biology staff with open-source tools on compute the organisation controls. It states that a protein scientist reviews every panel before anything is ordered or expressed, and it ends with "no toxins, no pathogen proteins, no patient data." The guide advises tailoring it to the actual targets and team.